**`pool` and `pool_id` in Claude Code self-hosting**

`pool` is the spelling that a Claude Code self-hosted environment takes in API fields, token claims, and metric names. `pool_id` is the environment ID. Both refer to the same object that claude.ai settings call an environment: a named group of your runners, the processes that execute cloud sessions on your infrastructure. Flag names that use `pool` are deprecated. Self-hosted environments are in public beta on Team and Enterprise plans.